The backend of a recipe-sharing site is written in Go, and its developer has been calling Claude by assembling HTTP requests by hand. He keeps writing his own structs for each request and response, and he would like a ready-made library to replace them.

Anthropic provides a Go SDK that supports the Claude API. It is installed with `go get`, and the module path ends in `/v2`:

```bash
go get github.com/anthropics/anthropic-sdk-go/v2
```

After installing, he imports the same path and creates a client:

```go
import "github.com/anthropics/anthropic-sdk-go/v2"

client := anthropic.NewClient()
```

The SDK supplies types such as `anthropic.MessageNewParams` for a request, which take the place of his home-made structs. Calls that suggest ingredient substitutions then go through `client.Messages.New`. The path to remember, for both installing and importing, is `github.com/anthropics/anthropic-sdk-go/v2`.